**When the session began in a mode that asks**

Omar, a research software engineer, began his Claude Code session in `acceptEdits` mode. Hours later he needs a thirty-minute simulation test, but Claude waits on the script it wrote, and the run stops at ten minutes.

He is working in Code Mode, the experimental feature in which Claude writes JavaScript that makes tool calls. Background code can run for up to two hours, and it needs a session started in auto or `bypassPermissions` mode. Omar's session first started in another mode, so the fix is a new session. If auto mode is available to him, he exits and runs this command with Code Mode on:

```bash
claude --permission-mode auto
```

Resuming the old session is not a dependable shortcut. On v2.1.331 or later, Claude can keep waiting if Omar resumes that session instead of starting a new one.